**Decision guide: which PDF source to send to Claude**

A PDF reaches Claude through a `document` content block in the Messages API, and that block accepts three kinds of source: URL, base64-encoded data, or a Files API `file_id`. Choosing among them takes two steps.

**First, what does the platform allow?** PDF support is stable on every platform listed here, but the permitted sources differ.

| Platform | Source restriction |
| --- | --- |
| Claude API | None noted |
| Claude Platform on AWS | None noted |
| Claude Models on Google Cloud (Anthropic managed) | None noted |
| Claude Models on Google Cloud (Google managed) | Base64 only |
| Amazon Bedrock | Base64 only |
| Amazon Bedrock (bedrock-runtime) | Base64 only |
| Microsoft Foundry | `file_id` needs a Hosted on Anthropic deployment |

On a base64-only platform the decision ends here. Microsoft Foundry users who want to reference uploaded files should check their deployment type before going further.

**Second, where is the PDF, how big is it, and how often will it be used?**

- If the document is hosted online, point to its URL.
- If it sits on the local system or otherwise has no URL, encode it as base64 and include the data in the request.
- If it is large, or if many requests will use it, upload it with the Files API and refer to it by `file_id`.

The third choice has a practical benefit for size. Request payloads are capped, at 128 MB on the first-party Claude API and at other values elsewhere, and a `file_id` reference keeps the payload small.